Where does the virtual machine's address go? A developer at an auction house has the cataloguing program running on a VM and is searching the request for a host or port field so that Claude can log in and work.

Claude doesn't connect directly to that environment. The computer use tool (`computer_toolset_20260801`) is a client toolset, which means that the developer's application runs every call. Claude's Messages API response contains `tool_use` blocks such as this one:

```json
{
  "type": "tool_use",
  "id": "toolu_01Ppr3sZ3TnE9m6VUu4RyH2K",
  "name": "type",
  "toolset_name": "computer",
  "input": { "text": "Lot 88, oak writing desk" }
}
```

The auction house's code performs the action with the block's `input` on its own container or virtual machine. It then returns a `tool_result` for each call in a new `user` message and calls the Messages API again. A dedicated machine with minimal privileges is the recommended precaution.